InfoTrack's plugin for Claude performs real-time searches across official government and regulated registries. Its Claude marketplace listing names four kinds of search as examples: company records, property titles, bankruptcy checks and security interests. The list ends with "and more", so these four are not presented as the complete range of what the Australian search plugin covers.